**Expected versus actual behavior, and relevant files**

Anthropic's agentic coding guide recommends that Claude Code users state expected versus actual behavior as clear acceptance criteria. Its example reads: "Expected: API returns 200 status with user data. Actual: Returns 401 with 'invalid token' message." The guide also tells users to share the specific code files, configuration files or data that relate to the issue, on the grounds that Claude Code can't debug code it can't see.